# SDK-Based Context Compaction in the Anthropic Python SDK

An agent that calls tools adds every tool result to its conversation history, so long tasks can outgrow the context window. Context compaction replaces that history with a short summary. A Claude Cookbook tutorial published November 24, 2025 describes an SDK-based form of it, which needs Python 3.11 or higher and Anthropic SDK 0.74.1 or later.

The feature is switched on with the `compaction_control` parameter:

```python
compaction_control={
    "enabled": True,
    "context_token_threshold": 5000,
}
```

Here `context_token_threshold` is the token count at which compaction triggers. The parameter works with `tool_runner`, which runs agentic workflows with tools. A simple chat application without tools has to implement the same idea by hand.

Once `tool_runner` sees that token usage has passed the threshold, five things happen in order:

1. The workflow pauses before the next API call.
2. A request for a summary is injected as a user message.
3. Claude writes the summary inside `<summary></summary>` tags.
4. The whole history, tool results included, is replaced with only that summary.
5. The task resumes with the compressed context.

The tutorial measured the effect on a customer service agent that processed 5 support tickets. Without compaction the run consumed 208,838 total tokens. With compaction, which fired twice, it consumed 86,446, a reduction of 58.6%.

For Opus 4.6, server-side compaction is recommended instead, because it manages context automatically with no SDK-level configuration. The SDK-based form is useful with older models, or when a different, cheaper model should write the summaries.